# Worked example: finding dream token counts on Claude Platform on AWS

An engineer on Claude Platform on AWS wants to see the token usage and memory store IDs of the latest dreams in a workspace. The beta List Dreams endpoint, `GET /v1/dreams`, fits because it sorts the workspace's dreams from newest to oldest.

The request goes to the regional AWS host. The `--aws-sigv4` and `--user` options make curl sign it with the access key pair, and two more headers carry the session token and workspace ID:

```bash
curl https://aws-external-anthropic.$AWS_REGION.api.aws/v1/dreams \
    -H 'anthropic-version: 2026-10-21' \
    -H 'anthropic-beta: dreaming-2026-04-21' \
    --aws-sigv4 "aws:amz:$AWS_REGION:aws-external-anthropic" \
    --user "$AWS_ACCESS_KEY_ID:$AWS_SECRET_ACCESS_KEY" \
    -H "x-amz-security-token: $AWS_SESSION_TOKEN" \
    -H "anthropic-workspace-id: $ANTHROPIC_AWS_WORKSPACE_ID"
```

The engineer then reads the objects in the response's `data` array, using the endpoint's example response as a map.

- **Token counts:** `usage` has `input_tokens` and `output_tokens`, along with `cache_creation_input_tokens` and `cache_read_input_tokens`.
- **Memory stores:** the arrays `inputs` and `outputs` contain entries such as `{"type": "memory_store", "memory_store_id": "..."}`. The example gives `output_behavior` as `{"type": "create_new"}`.
- **Identity:** `id` and `session_id` label the row, and `type` reads `"dream"`.
- **State:** `status` shows a value such as `pending`, and `error` holds `message` and `type`.
- **Timing:** the timestamps are `created_at`, `ended_at` and `archived_at`.
- **Setup:** `model` contains `id` and `speed`, and `instructions` is a separate field.

For this task, a table with columns for `id`, `created_at`, `model.id`, the four `usage` counts and each `memory_store_id` covers what the engineer set out to see.